A ferry operator's developer has drafted a notice warning staff that Claude will lose access to the timetable server for ten minutes on Sunday night while a certificate is swapped. The connection is an MCP tunnel in Claude Enterprise, and the company issues the server certificate itself.

Renewing your own server certificate on the tunnel needs no restart, because the tunnel's proxy loads the new certificate itself. The renewal is still manual work: no job renews a server certificate that you issued, and requests fail when it expires.

Two occasions call for a renewal: the expiry date is approaching, or a hostname has to be added. In both cases, issue a new `tls.crt` and `tls.key` from your certificate authority, check the certificate, write both files to each install, and look for `TLS certificate reloaded` in the `mcp-proxy` log.